A developer who reads that a Claude feature is available "on Google Cloud" or "on Vertex" has learned about Google's Vertex AI. That statement doesn't carry over to the separate offering that Anthropic runs. For that offering, the check has two steps: look up whether the first-party Claude API supports the feature, then see whether the feature is one of the listed exceptions, such as Managed Agents webhooks or server-side `fallbacks`. The platform checked this way is Claude Models on Google Cloud (Anthropic managed).